**Added a hook in the Enterprise Admin Console and now edits are blocked on some machines. Why?**

Check whether the program your hook runs is actually present on those machines. The Enterprise Admin Console sends Claude Code the hook setting, but it does not install the program the hook points to. Installing it on each developer's computer is your job.

When the program is absent and the hook has `onFailure` set to `block`, Claude Code blocks every tool call that the hook matches. A hook matching Claude's Write and Edit tools, for example, would stop all of those edits on a computer that lacks the program. Install the program everywhere before you save the hook in the console.